At a machining plant, jobs on the floor are created and tracked only in the shop-floor system. The business system holds none of them. A continuous-improvement engineer fears that joining the two will flag every job as an error.

The data-consolidate skill in the Claude for Manufacturing plugin covers this through the plant profile's `### ERP scope` section, which scopes each pull from the ERP, the enterprise resource planning system (NetSuite or Infor M3). That scope can say that production work orders are **MES only**, meaning that they exist only in the manufacturing execution system.

Where the scope says so, Claude takes work order identity from the MES export and says so once. It never reports every MES row as unmatched against an ERP that holds no production work orders. The engineer sees one statement about where the identity came from.